Some organizations serve their API and their token endpoint from the same host. To let Claude call that shared host through a Claude Tag authorization server connection (part of federated agent access), the token endpoint has to sit in its own folder, as `https://auth.example.com/oauth2/token` does under `/oauth2`, and the connection has to list **Allowed API paths**. Only with both in place can the token endpoint's host be added to **Allowed API hosts**.